Kenji's company reaches Claude through a third-party provider. He switched reasoning off in his Claude Code settings, yet the model still sometimes thinks before it answers, and he suspects a typo in the file:

```json
{
  "alwaysThinkingEnabled": false
}
```

The JSON is correct. The `alwaysThinkingEnabled` key, set to `false`, is meant to turn extended thinking off for every session, but Claude Code handles third-party providers differently. There it omits the `thinking` parameter from the request instead of turning thinking off, so an adaptive-reasoning model may still think.

Kenji can't get around this with `MAX_THINKING_TOKENS` set to `0`, because that environment variable carries the same model and provider limits. Separately, `false` has no effect on models that always think, such as Opus 5.5, Sonnet 5.5, Haiku 5.5 and the Fable models.